Defining what an agent is, holding an interaction with it and describing how its workspace gets provisioned are each backed by an API path in Claude Managed Agents. The definition lives at `/v1/agents`, the interaction at `/v1/sessions` and the provisioning template at `/v1/environments`. The isolated compute instance that executes tools is the exception among the four core concepts: it is called the container, and no endpoint exists for it.